Every session tied to one recurring job can vanish together from a Claude Enterprise organization's Compliance API results. One cause of that pattern is a user removing the scheduled task behind the job, an action open to the user at any time. The removal takes along all the sessions that the task's runs started. Nothing in the Compliance API brings those conversations or their transcripts back, so the loss is permanent as far as that API is concerned.